A museum's catalog-tagging agent accepts a request, then never manages to run the script that reads the image metadata. The team has just moved self-hosted Claude Managed Agents on GKE to the Agent Sandbox `v1beta1` API, and it is also partway through upgrading to a new release.

Order matters here. While an upgrade of self-hosted Managed Agents is in progress, the team first finishes the upgrade's "Start the new release" part. It runs that part's `helm upgrade` for any sandbox chart that it didn't switch or reinstall during the move. Only then does it check the migration, by having a new session and an older one each run a command.

If either session still fails, the place to look is the log of the dispatcher, the component that gives each session its own sandbox pod:

```bash
kubectl -n cma logs deployment/cma-dispatcher
```